**Review of a rollout plan for Claude for nonprofits**

A literacy charity drafted a plan for adopting the Claude Team plan at nonprofit pricing. The reviewer's comments follow each line.

> Allow two weeks for Anthropic to check our status.

Verification is done by Goodstack, Anthropic's partner, through a short form, and it takes 2–3 minutes for Team plans. Problems with verification go to Goodstack. Had the charity wanted Enterprise pricing, the route would be Anthropic's sales team.

> Issue new addresses to tutors so everyone has the same email domain.

This can be dropped. Team members are not all required to use one domain.

> If the discount link fails, abandon the sign-up.

Replace this with the fixes. After approval, sign in with the email used for verification and apply nonprofit pricing. Should that fail, clear the browser cache and try an incognito window, or contact support. A greyed-out Team plan option calls for checking that the correct account is signed in and has admin permissions.

> Copy material from Slack and Google Drive into Claude by hand.

Both have connectors, which link Claude to outside tools. So do Microsoft 365, Gmail, Asana and HubSpot, and the full set can be browsed in the connector directory.

> Budget for full price from next year.

The nonprofit discount continues while the charity maintains its nonprofit status.

> Accept tax on invoices.

Submitting a tax exemption certificate through Anthropic support brings a refund and exempts future invoices.